Few-shot prompting, also called multishot prompting, means placing a few examples inside the prompt sent to Claude. For current Claude models, including Claude 4.6 and later models and Claude Haiku 4.5, examples are one of the most reliable ways to steer three properties of the output: its format, its tone and its structure. A small number of well-crafted examples improves both the accuracy and the consistency of the responses.